**Choosing a setting for the most difficult work**

For the hardest coding problems and agentic tasks on Claude Sonnet 5, the recommended move is raising the effort parameter to `xhigh`. A developer who wants the greatest capability available, with token spending unconstrained, picks `max` instead. These two are part of a set of five effort levels that also includes `high`, `medium` and `low`. Effort is the Claude API control that weighs intelligence against tokens spent.